Rafael, the Owner of an architecture studio's Claude Team plan, opens the admin page for a task tracker's connector so he can stop its board from appearing in staff chats. He finds the permissions area, and no tools are listed there.

When **Organization settings > Connectors** (https://claude.ai/admin-settings/connectors) lists no tools for a connector, the Owner has to connect that connector with their own account first. This step is part of blocking the tools of an interactive connector, a connector that shows a service's app inside Claude conversations, on Team and Enterprise plans.

After connecting it himself, Rafael notes the names under **Interactive tools** in his own connectors list. He then returns to the connector in organization settings, finds **Tool permission restrictions** or **Tool permissions**, and selects **Blocked** for each interactive tool. Members can't override that choice.